Marcus is bumping the dependencies of a device-check page that nobody has touched in a long while. He wants to know what deserves a second look once the new version is installed.

The page relies on the Zoom Probe SDK, Zoom's web diagnostics kit. The Probe SDK runbook in the partner-built Zoom plugin (Anthropic's knowledge-work-plugins repository) warns that API and option naming can drift by version, and it says to validate names against the current Probe SDK reference.

On upgrades, it names two things to re-check: renderer option naming, which concerns how the video test is displayed, and the field names of the diagnostic report. It also says to re-check browser compatibility assumptions against current docs. The official docs it lists are https://developers.zoom.us/docs/probe-sdk/ and https://marketplacefront.zoom.us/sdk/probe/index.html, so Marcus compares his code with those.